Whether a browser call in the Claude Messages API was made by the model directly or by a server tool acting on its behalf is recorded in a `caller` field of type `ToolUseCaller`. Alongside it sit the type "tool_use", an identifier that fits the pattern `^[a-zA-Z0-9_-]+$`, the tool's own input, the tool's name, and the toolset name "browser". Together these six fields form a browser tool use block, such as `BrowserScrollToolUseBlock` for "scroll" or the `BrowserSwitchTabToolUseBlock` below.

```
type: "tool_use"
id: string
caller: ToolUseCaller
input: BrowserSwitchTabInput
name: "switch_tab"
toolset_name: "browser"
```